Well under a second is how long a full verification cascade takes on a small specification, according to a July 2026 claude.com article about Datadog. In that time the spec goes through four independent checks: symbolic reasoning that proves guards satisfiable and invariants inductive, exhaustive exploration of every reachable state, deterministic simulation, and randomized property testing. Passing all four is the condition for a spec to be loaded by Datadog's kernel, Temper.